The membership of a Slack group DM, or the way Slack shares that conversation, can prevent Claude from answering a top-level `@Claude` mention there. A group DM is a direct message among several people. When one of these two causes applies, the reply that Claude Tag posts reads: "Group DMs aren't supported yet. Try a channel or a 1:1 DM instead."